A podcast producer named Ines reads web addresses aloud on air, so she needs them brief. Over a season she makes new ones, checks old ones, fixes one that was set up wrong and removes another. She wonders whether that whole cycle is available from Claude.

The Bitly plugin for Claude lists six tools that concern the short links themselves. Four cover a link's life: `create_short_link`, `get_short_link_details`, `update_short_link` and `delete_short_link`. Going by their names, these match her making, checking, fixing and removing. Two more tools, `expand` and `custom_backhalf`, are on the list as well.

Ines can find all six under Tools on the Bitly plugin's Claude marketplace page. The plugin exists so that Bitly links can be created, tracked and managed directly from Claude without switching contexts.